A security lead at a software agency, Bram, set `permissions.defaultMode` in Claude Code's managed settings, assuming it fixed how sessions handle approvals. During a pairing session he saw a colleague press a key combination and land in a different mode.

That key sets a default and nothing more. A developer can change the permission mode with `--permission-mode`, with `--dangerously-skip-permissions`, or by pressing `Shift+Tab` during a session. To limit the choice, Bram deploys a key that blocks one mode. For example, `permissions.disableBypassPermissionsMode` turns off `bypassPermissions` mode:

```json
{
  "permissions": {
    "disableBypassPermissionsMode": "disable"
  }
}
```

He puts this in `managed-settings.json`, or whichever managed source his agency deploys. The key blocks that single mode, while `permissions.defaultMode` continues to set the default.